**Q: Which Claude models came with the FedRAMP High/IL2 launch on Vertex AI? Just one?**

Federal agencies got access to the complete Claude model family, according to Anthropic's April 2, 2025 announcement that Claude was authorized for FedRAMP High and DoD Impact Level 2 (IL2) workloads on Google Cloud's Vertex AI. Anthropic singled out Claude 3.7 Sonnet as part of that family and called it "our most intelligent model to date." That description was Anthropic's own claim about its lineup on the date of the announcement. Agencies reach the models through the Vertex AI Model Garden, from a Google Cloud environment with Assured Workloads configured for FedRAMP High or IL2.